**Why an archived memory store is missing from the list**

After a Claude Managed Agents memory store (beta) is archived, which makes it read-only, a default listing of the workspace's stores no longer shows it. To see archived and active stores together, turn on the flag named `include_archived`, written `IncludeArchived` in Go and C# and `includeArchived` in PHP and Java. This Python loop sets it and prints the `id`, `name`, and `archived_at` of every store:

```python
for memory_store in client.beta.memory_stores.list(include_archived=True):
    print(memory_store.id, memory_store.name, memory_store.archived_at)
```